`ppc-budget-forecast` is among the agent skills in the PPC & Paid Media Skills plugin from Automations.app, found in the Claude marketplace. The listing says it builds low/base/high media forecasts, along with budget allocations and pacing plans. It produces these planning outputs without changing spend.